**Q: I've been setting `onlyRollup: false` in my TRES Finance count queries to leave out things we already rolled up. That does the job, doesn't it?**

It doesn't. According to the tres-rollup-rules skill in the TRES Finance plugin for Claude Code, `onlyRollup: false` is a no-op. The filter that works is `excludeRollups: true`, and the skill tells Claude to add it to every discovery and count query on `subTransaction`. It drops ROLLUP and ROLLUP_FEE sub-transactions, so the counts reflect what a new rollup rule would actually capture, matching the rollup engine's own selection. Without it, groups that a prior rule has already rolled up would be double-counted.